A sports-scores site has an agent refresh its summaries each day at noon. The developer notices sessions starting a few minutes after the hour, although the listed upcoming times all say noon, and he begins hunting for a bug.

For a scheduled deployment in Claude Managed Agents (beta), this offset is expected. The timestamps in `schedule.upcoming_runs_at` reflect the exact schedule configured. Actual execution applies jitter, a small shift in start time that distributes load. The jitter is up to 15 percent of the interval between runs, with a minimum of 5 seconds and a maximum of 9 minutes.

For a daily schedule, 15 percent of the interval far exceeds the cap, so the 9-minute maximum applies. For a run every 10 minutes, the jitter is up to 90 seconds. Any step that depends on the summaries should allow for that shift.